A jump from 2,679 to 10,682 input tokens occurred within one streamed Claude Messages API response, in which Claude Opus 5.6 ran a web search for New York City weather. The smaller figure came at the start, in `message_start`, and the larger one at the end, in `message_delta`. Code that records usage only from the opening event can therefore see far fewer `input_tokens` than the final count shows.